To catch stalled output, the developer of a PHP tabletop-campaign journal wrote a timer that notes when the last piece of Claude's text arrived and aborts the loop after 45 quiet seconds. The timer code is fiddly, and she would like to delete it.

The Anthropic PHP SDK has this limit built in. A stream that has started fails once 5 minutes pass with no data. The `streamIdleTimeout` request option, given in seconds, changes how long that silence may last. It can be set on the client for all requests or passed for one request through `requestOptions:`.

```php
use Anthropic\RequestOptions;

$client = new Client(
    requestOptions: RequestOptions::with(streamIdleTimeout: 45),
);
```

With this client, a started stream fails after 45 seconds without data. The setting is separate from `timeout`, the option that replaces the 10-minute default for non-streaming requests.